**I'm brand new to mind mapping with an AI and don't know what to ask for. Does MindMeister give you anything ready-made to start from?**

MindMeister offers what it calls template skills, which are pre-built workflows meant to help users get started quickly with its plugin for Claude. The ones it names cover brainstorming, OKR planning, strategic frameworks, lesson plans and team meetings, and MindMeister indicates there are more beyond those. So if you need to plan a team meeting or run a brainstorm, you can begin from a workflow that MindMeister has already put together for that purpose rather than designing the process yourself.